**Strict sandbox mode with Code Mode**

Strict sandbox mode keeps shell commands inside the Claude Code sandbox even when code asks to run them unsandboxed. It matters in Code Mode, the experimental Claude Code feature in which Claude writes JavaScript that makes tool calls, because that JavaScript can make such a request. In auto mode, the classifier that checks Claude's work reviews the piece of code containing the request. The command doesn't receive a separate review of its own.